**I like strict validation. Planning to raise an exception on any `provenance` value outside my enum when ingesting Compliance API local session transcripts. Good idea?**

Loosen it. Code that reads these Claude Enterprise transcripts should tolerate `provenance` types and reasons that it doesn't recognize. `provenance` describes how a message's content was captured, and `null` means verified content. Count a record with the field set as present but unavailable or unverified, never as missing.

```python
prov = message["provenance"]
status = "verified" if prov is None else "unavailable_or_unverified"
```

That Python keeps unknown types without failing. Expect marker (`synthetic_marker`) and client-asserted (`client_asserted`) messages to begin with a bracketed explanatory `text` block flagged `truncated: true`, for example `[system prompt content not shown]`.